# Design note: how much to trust Claude Desktop's EDR install attributes

This note covers a dashboard built on the events that Claude Desktop sends to an OpenTelemetry collector about installing an endpoint detection and response (EDR) sensor in Claude's virtual machine (VM).

**Label results as reports.** A `lam_vm_edr_extension_install_completed` record means that `install.sh` exited 0 at one start. The script's actions and the sensor's current state are outside what it shows, so the dashboard shouldn't present it as proof that a device is protected. The VM describes itself in most attributes, and root inside the VM can report whatever it likes.

**Mark package fields as VM claims.** Both the completed and failed events can carry these:

- `edr_vendor_id`: the vendor that signed the package, according to the VM.
- `edr_vendor_verified`: whether the VM says a signature check supports that vendor ID.
- `edr_package_sha256`: the SHA-256 the VM reports for its own copy of the package.
- `edr_root_kind`: `production` or `test`, naming the VM's key list that matched the signature.

The completed event also carries `edr_signature_expires_epoch_s`, the signature's expiry in Unix seconds as the VM states it.

**Show who decided.** `guest_reported` is `false` when Claude Desktop or its Windows VM service made the decision, which happens for the failure kinds `switched_off` and `refused_host`. Every other result sets it to `true`, including `unknown` when no answer came from the VM. Run-time charts should allow gaps, because failed events include `duration_ms` (milliseconds) only for `script_failed` and `unknown`.

**Flag suspect successes.** `test_hooks_latched` should be `false`. When a completed event from a released build has it set to `true`, the dashboard shows that install as unconfirmed, and an admin checks how the app was started.